The Compliance page in Claude Console, at `platform.claude.com/data-controls/compliance`, indicates whether an organization can enable the Compliance API through self-service. Two outcomes mean that it cannot. One is a page-not-found error when the page is opened. The other is a page that loads but lacks the **Compliance API** section. In either case the organization is not eligible for self-service enablement.